A running result and the wait tool are the two parts that an application supplies to use async tools on the Claude Messages API. The running result is a `tool_result` block whose `status` is `"running"`. Sent in reply to a slow custom tool call, it leaves that call open so the conversation can continue. The wait tool is declared in `tools`, and the application answers it. A supported model, such as Claude Opus 5.5, calls it when there is nothing else to do or say until a result arrives. Async tools run only on select models, and the list depends on the platform.